**Keycloak broker and token-exchange flows on a Claude apps gateway**

In Keycloak broker and token-exchange flows, the `azp` (authorized party) value that a Claude apps gateway sees may be something other than the `client_id` from the gateway's own OAuth client registration. The gateway can be told to accept further `azp` values alongside `client_id`. Those values are listed in `gateway.yaml` under the optional key `oidc.additional_authorized_parties`.